An agent task that runs for many turns on the Claude API can outgrow the context window, and the quality of responses declines as the conversation gets longer. Keeping the active context small addresses both concerns. The Claude API does this by having Claude summarize the older turns on the server and putting the summary in their place, a beta feature named compaction.